Two teams at a ticketing startup write services in different programming languages, and both must connect to Zoom chat in the same way. Their architect, Hana, wants an example that lets her line up the implementations side by side.

She is looking for parity across runtimes, which is the case that the Zoom plugin's Team Chat sample comparison assigns to the multi-language sample. The plugin is a partner-built Claude plugin in Anthropic's knowledge-work-plugins GitHub repository. The comparison describes this sample shape as "Useful for comparing auth and verification patterns," so Hana can see how each language handles authentication and verification.

One warning comes with it: "Feature coverage often drifts between languages." A feature present in one language's version may be absent from another. Hana should check each language's version for the features her teams need before treating the versions as equivalent.